A game studio generates quest dialogue with `claude-sonnet-5-6` and long story arcs with `claude-opus-5-5`. The developer hopes to let both pipelines consult `claude-sonnet-5-6` for plot planning through one shared configuration.

The Claude API's advisor tool (beta `advisor-tool-2026-03-01`) provides that kind of consultation: the request's `model` is the executor, and the tool's `model` is the advisor that guides it mid-generation. The shared choice fails for one pipeline, though. Executors `claude-opus-5-6`, `claude-sonnet-5-6`, `claude-opus-5-5`, `claude-opus-5`, `claude-fable-5` and `claude-mythos-5` accept `claude-mythos-5-2`, `claude-fable-5-2`, `claude-mythos-5-1`, `claude-fable-5-1`, `claude-mythos-5`, `claude-fable-5`, `claude-opus-5-6`, `claude-opus-5-5`, or `claude-opus-5` as advisor. Within this group, only a `claude-sonnet-5-6` executor also accepts `claude-sonnet-5-6`, so the story-arc request would return `400 invalid_request_error`.

An advisor from the common list serves both pipelines:

```json
{"type": "advisor_20260301", "name": "advisor", "model": "claude-opus-5-5"}
```